The WordPress plugin in the Claude marketplace is listed at claude.com/marketplace/plugins/wordpress-com and carries the tagline "Build & publish with WordPress". Its stated function is to let a person build and manage WordPress sites through a conversation. The listing covers both halves of that description: creating a new site from what the user describes, and working on a site that the user already has.